`Error` is the state an NVIDIA OpenShell sandbox enters in the anthropics/claude-quickstarts demo when the process holding it open is killed, and the agent runs as the same user as that process. The host script `on-work.sh` then deletes the sandbox, `/workspace` included. Stopped sandboxes, by contrast, are never removed automatically. The following command deletes all of the demo's sandboxes, running ones included, together with their logs:

```sh
openshell sandbox delete $(openshell sandbox list --selector app=shs-openshell --names)
```